**My request to Claude Models on Google Cloud (Anthropic managed) returns 404 `not_found_error` for the model. I thought maybe I needed another IAM role?**

A 404 `not_found_error` for a model means that your Anthropic organization doesn't have access to that model, and the fix is to use another model. A missing role such as `roles/claude.user` is something to check for a 403, which is a different error. Keep in mind which organization is involved: setting up this platform creates a new one, separate from any that your company already had, and it is that new organization's access that counts. When you pick a replacement, write its ID in the Claude API form, such as `claude-sonnet-5-6`, with no prefix and no `@` date separator.